Every prompt, system instruction and reply in a wine-pairing app gets copied into a home-made log table, because its developer wants to see exactly what Claude was sent when a pairing looks strange. The table drifts out of step with the timing data in her monitoring tool.

OpenTelemetry tracing for the Claude API can hold that text in the trace itself. A trace records one request through a system, and a span is one step in it. Switch to the Full content mode, since the default, Metadata only, leaves out prompts and responses. Then open the `anthropic.messages.create` server span, which the API emits for the Messages API request, and read three attributes:

- `gen_ai.system_instructions`: the system prompt
- `gen_ai.input.messages`: the request's messages
- `gen_ai.output.messages`: the response

Her observability platform stores this content under its own access and retention settings, which she should check against her organization's requirements.